A two-person team builds greenhouse monitoring software. Production runs on Kubernetes, and they want Claude to call a sensor service that has no public address. Neither developer has set up this kind of connection, and their plan was to experiment directly on the cluster.

MCP tunnels on Claude Platform, in research preview, connect a workspace to private Model Context Protocol (MCP) servers, and the install method follows the deployment target:

| Target | Method |
| --- | --- |
| Kubernetes cluster | Anthropic Helm chart |
| Single host (a VM) or local testing | Docker Compose |

Newcomers should begin with the quickstart, the shortest route to a working tunnel, which uses Docker Compose and a sample MCP server. The team should get that running locally first, then configure the production deployment on their cluster with Helm. Had production been one VM, Docker Compose would serve there too.